**Q: `MyMCP` is a dull name and I'd like to change it in my Cloudflare Workers MCP server. Is editing `src/index.ts` enough? I figured the config doesn't care what the class is called.**

The config does care. The Cloudflare Workers reference in the `build-mcp-server` skill (Anthropic's mcp-server-dev plugin) says that renaming the `MyMCP` class means updating two fields in `wrangler.jsonc` to match: `new_sqlite_classes` and `class_name`. The first sits in the `migrations` entry and the second in the Durable Object binding:

```jsonc
"migrations": [{ "new_sqlite_classes": ["MyMCP"], "tag": "v1" }],
"durable_objects": {
  "bindings": [{ "class_name": "MyMCP", "name": "MCP_OBJECT" }]
}
```

Replace `MyMCP` with the new class name in both places.